`mode` sets the permission mode in a `https://claude.ai/code/new` link, which opens a new Claude Code session page in the Claude app for iOS and Android. It takes two values. `plan` selects Plan mode. `code` depends on the kind of session: it selects Accept edits mode for a cloud session, which runs on cloud infrastructure, and Manual mode for a Remote Control session, which runs on the person's own computer. On some Android accounts the app ignores `mode=code`, and the browser fallback ignores `mode` entirely.

```text
https://claude.ai/code/new?mode=plan
```